Pre-built Anthropic skills cover common document tasks in Claude Managed Agents (beta): PowerPoint, Excel, Word and PDF. Each is referenced by name in the agent's `skills` array, with `type` set to `"anthropic"` and the name in `skill_id`. Example names are `"xlsx"`, `"docx"`, `"pptx"` and `"pdf"`. This array attaches two of them:

```json
[
  {"type": "anthropic", "skill_id": "docx"},
  {"type": "anthropic", "skill_id": "pdf"}
]
```